Six months is the window for recent news when Claude researches a competitor with Anthropic's Marketing plugin, and that news includes press releases, funding, launches and partnerships. The news search is one of five web-search areas. The others are the competitor's website with its homepage messaging, product, about and pricing pages; its content strategy; review sites and outside comparisons; and, optionally, its job postings. The competitive-brief skill sets out this research process.